**Q: Saw `claude-fable-5-2-fast` in a colleague's config. Is that a different model, and is fast mode a Foundry-only thing?**

That ID is how fast mode for Claude Fable 5.2 is identified on Claude in Microsoft Foundry, where fast mode has its own model ID and is available for deployments hosted on Anthropic.

Fast mode isn't limited to Foundry. For Claude Fable 5.2, it's available in Messages API requests on four platforms: the Claude API, Claude Models on Google Cloud (Anthropic managed), Claude Models on Google Cloud (Google managed), and Claude in Microsoft Foundry. Claude Mythos 5.2 also has fast mode in Messages API requests. Check fast mode availability for that model separately to see which platforms offer it.